**Catching truncated Claude answers in an observability backend**

A cut-off Claude answer does not make the SDK call raise, so span status won't reveal it: on Anthropic Python SDK OpenTelemetry spans, `OK` only means that the call returned. Truncation shows up in the stop reason instead. Filter the `anthropic.messages.create` spans for a stop reason of `max_tokens` and alert on the matches. The attribute to filter on is `anthropic.message.stop_reason`, and it is exported in the default `metadata_only` content mode, so prompts and responses don't have to be recorded. These spans are a beta feature whose names may change.